**Briefing: Claude at Optiver beyond exchange engineering**

**The firm.** Optiver trades with its own capital and supplies liquidity on more than 100 exchanges. It began in 1986 on the floor of Amsterdam's European Options Exchange and is now a global firm driven by technology and research. Anthropic's case study reports 2,000 people writing code in engineering, trading and research across APAC, the US and EMEA, supporting over 10 million trades a day. The product featured in the study is Claude Code.

**Research.** Claude's use has extended into backtesting, which is core to any quantitative trading firm. A backtest feeds historical market data through a trading model to see how the model would have performed, and such runs are memory-hungry. Looking for waste used to begin with an engineer's hunch. Under the newer arrangement, engineers state the goal and Claude works with Optiver's internal profiling tools to measure, trace and fix the inefficiencies itself. Early results show backtests needing 30% less memory, which lets the same machines run more of them.

**The wider workforce.** Optiver has opened agentic AI tools, Claude among them, to every employee. Staff known as AI champions help colleagues find uses and build skills. Michael Lepa, Head of Technology Ecosystem and Innovation, said: "It allowed people to adopt the same tooling that developers were using."

**Strategy.** Optiver is building on this work through Tech 2030, an internal strategy led by its CTO, Lance Braunstein. The strategy aims to give the firm reusable platforms and faster research, to bring agentic workflows into engineering, research and core operations, and to let engineers turn their ideas into live impact in the markets. Claude is one of the technologies helping Optiver work toward that goal.